One question picks both the import and the method for a Claude API message request in C#: is the feature behind an `anthropic-beta` header? If it is not, the Anthropic C# SDK program imports `Anthropic.Models.Messages` and sends through `client.Messages.Create`. If it is, the feature counts as beta, and the program takes the beta route, which means the namespace `Anthropic.Models.Beta.Messages` together with `client.Beta.Messages.Create`.

```csharp
using Anthropic;
using Anthropic.Models.Beta.Messages;

AnthropicClient client = new();

var response = await client.Beta.Messages.Create(new MessageCreateParams
{
    Model = "claude-opus-5-6",
    MaxTokens = 4096,
    Betas = ["<beta-flag>"],
    Messages = [ new BetaUserMessageParam { Content = "..." } ],
});
```